**Q: Our team has two versions of a Claude prompt and we've been arguing about which is better. What would setting up an eval actually buy us?**

It buys you numbers. The key benefit of a prompt evaluation workflow is objective measurement of prompt performance: you run each version over a dataset of sample inputs, send the prompts to Claude, have a grader score the responses, and average the scores. With that in place you can do three things:

- Compare different prompt versions numerically.
- Use the version with the best score.
- Continue iterating to find even better approaches.

In Claude Academy's illustrative example, prompt v1 scores 7.66 and prompt v2 scores 8.7, so v2 is the one to use and the starting point for further revisions.